**Testing versus every other app status when Anthropic limits who pays**

**Testing** is the one OAuth app status that lets an organization *limited to billing customers* charge a user profile linked to itself, meaning linked to the organization that owns the app. The limit, part of the Linked billing beta in Claude Platform OAuth, requires every Claude API model request to bill a linked user profile, the record that represents a customer. When the app has any status other than **Testing**, requests billed to that self-linked profile come back with `linked_billing_required`.